**How does Claude fit into Accenture's security platform?**

Accenture's platform is called Cyber.AI, and Claude Opus reasons across the model of the environment that it builds. Anthropic's May 21, 2026 article described Cyber.AI as an agentic platform that connects assets, identities, threats and controls into a single operational model. Opus reasons across that model, with detection, prioritization and remediation running as a continuous loop. Anthropic placed Cyber.AI among the partner offerings aimed at closing the gap between finding vulnerabilities and fixing them, and noted that Accenture validated it at scale internally first.